Remote Control lets you drive a running Claude Code session from your phone or browser, using the Claude mobile app or claude.ai/code. Claude keeps running on your own machine, in the CLI, Desktop or VS Code. To set it up, run this command:

```
claude remote-control
```

The slash command `/remote-control` is the other way to turn it on.